**The biggest lever on tool performance in the Claude API**

Detailed explanatory text matters more to tool performance on the Claude API than any other factor. State the tool's function, the situations that call for it and those that don't, the meaning and effect of every parameter, and its important limits. For a stock price tool, that means saying that the ticker must belong to a company on a major US exchange, that the result is the latest trade price in USD, and that no other company information comes back. This text belongs in the tool definition's `description` field.